# Glossary of MCP tunnel terms in the Claude Console

These terms come up when setting up MCP tunnels on Claude Platform. The feature is a research preview, and organizations ask for access at claude.com/form/mcp-tunnels.

**MCP tunnel.** A route that carries traffic to MCP servers in your private network. It is not a hosting service: you need one or more MCP servers already running on your side.

**Tunnel stack.** The software you run inside your network, deployed with Helm or Docker Compose, that dials in to establish the connection.

**Tunnel name.** A required label that you type in the **Create tunnel** dialog after clicking **New tunnel**. People see it in three places: the tunnel list, the detail page, and the picker where MCP servers are attached to an agent.

**Tunnel ID.** An identifier that starts with `tnl_`, shown on the tunnel's detail page.

**Tunnel domain.** A hostname such as `abcd1234.tunnel.anthropic.com`. You don't choose it; it is assigned automatically. The proxy uses it as `tunnel_domain`, and it goes in the subject alternative name (SAN) of the server certificate.

**Programmatic access.** The setup in which the stack authenticates to the Tunnels API through Workload Identity Federation, with short-lived API tokens minted from your identity provider.

**OIDC issuer.** The registration for the identity provider whose tokens the stack presents. Add one on the **Issuers** tab at `platform.claude.com/keys/workload-identity`.

**Federation rule ID.** An identifier that starts with `fdrl_`, needed only with programmatic access. Federation rules exist at the organization level and are not stored on the tunnel, so look on the **Rules** tab of the same Workload identity page.